# Why MCP extensions are organized the way they are

An extension to the Model Context Protocol (MCP) is an optional addition to the specification that defines capabilities beyond the core protocol. SEP-2133, a Standards Track proposal created on 2025-01-21, set out the framework for such extensions. It has Final status and is kept as a historical record of the accepted design. Later protocol changes are not reflected in it, and the current MCP specification and its changelog hold the authoritative requirements.

Three principles shape the design. The first is to start simple, with a modest mechanism that lets people build and propose extensions in a structured way. The second is clear governance, which for now gets more attention than implementation details. The third is to refine later, adjusting the approach once there is more experience with extensions.

The governance principle shows in the choice of extension repositories. SEP-2133 does not leave each extension to stand alone. It groups extensions into repositories, because a repository is a natural unit of grouping and governance, and its maintainers can enforce structure and conformity on the extensions inside it. Grouping also heads off a specific failure, in which several extensions covering the same area work in incompatible ways. A further benefit is that much of the governance work can be handed to the repository maintainers.

Versioning is kept loose for a related reason. Since extensions are optional additions, nothing requires their versions to be tied to versions of the core protocol, and separate versions let extension authors iterate more rapidly. SEP-2133 says that extensions SHOULD be versioned but leaves the exact versioning approach unspecified.